**Four teams ask whether async tools in Claude Managed Agents are for them**

Async tools are a beta feature that lets an agent in Claude Managed Agents reply and keep working while its tool calls run. These cases show who benefits.

**The platform team** has an agent on Claude Opus 5.6 whose deploys last several minutes, and they want the release note drafted during that time. This is the situation the feature is built for. A deploy is a risky step, so they should study safe use of async tools before building.

**The support team** has an agent on Claude Sonnet 5 whose tools look up an order and return at once. All of its calls are short, so a session without async tools is the simpler design.

**The research team** has slow tools but wrote its own tool loop, sending requests and feeding back tool results itself. The matching feature for them is async tools on the Messages API.

**The infrastructure team** has slow tools in Managed Agents and uses Claude Mythos 5.2 on Claude Platform on AWS. The workload fits, but no Claude Mythos model is listed for async tools on that platform.

The beta is offered on the Claude API, Claude Platform on AWS, and Claude Models on Google Cloud (Anthropic managed). Supported models are Claude Opus 5.6, 5.5, 5 and 4.8; Claude Sonnet 5.6, 5.5 and 5; Claude Haiku 5.5; Claude Fable 5.2, 5.1 and 5; and, outside AWS, Claude Mythos 5.2, 5.1 and 5. The infrastructure team can either pick a model from another family or use one of the two platforms that list Claude Mythos.